**Internal newsletter, September 12, 2025: Claude Platform news sorted by who should read it**

*For backend developers.* Two more languages gained SDKs in the past few weeks, both in beta. PHP came first, on August 27, and its code is on GitHub at `anthropics/anthropic-sdk-php`. C# followed on September 8 at `anthropics/anthropic-sdk-csharp`. The storefront group and the .NET warehouse group should each name someone to evaluate the relevant beta.

*For people who build tools for Claude.* On September 3, Anthropic launched support for citable documents in client-side tool results, meaning the results that our own code sends back after handling a tool call. The team behind the product-manual lookup tool is the obvious first user.

*For administrators.* August 18 delivered two things. The Usage and Cost API let administrators monitor an organization's usage and cost data programmatically. The Admin API also gained its Organization Info endpoint, which retrieved information about the organization.

*For engineering leads.* The Claude Code Analytics API launched on September 10. It gave organizations programmatic access to daily aggregated usage metrics for Claude Code: productivity metrics, tool usage statistics, and cost data.

*Reader question.* "Both reporting APIs mention cost, so which one do I use?" Match the API to the subject of the report. The Usage and Cost API was released for an organization's usage and cost data, while the Claude Code Analytics API was launched for day-level figures about Claude Code specifically.